**Telling Claude about a function it can call**

Three pieces of information describe a callable function to Claude: what it is called, what it does, and what input it expects. For a weather lookup that must receive a place, the input is an object, `location` appears as a string under `properties`, and `required` lists it.

```python
weather_tool = {
    "name": "weather",
    "description": "Get current weather information for a location.",
    "input_schema": {
        "type": "object",
        "properties": {
            "location": {"type": "string", "description": "The location to get weather for."}
        },
        "required": ["location"],
    },
}
```

In the Anthropic Python SDK, this definition goes into the Messages API request as `tools=[weather_tool]`.